**Q: The response to my plugin version upload has `assessment` set to null under `content_scan`. Is the response broken? What should it contain?**

That is a valid response. In the Claude Enterprise Plugins API, a freshly uploaded version can come back with its content scan still in progress:

```json
"content_scan": { "status": "processing", "assessment": null, "reason": null }
```

Your parser should allow `null` for both `assessment` and `reason`.

The object that `POST /v1/organizations/plugins/{plugin_id}/versions` returns has `type` set to `plugin_version`. Its `id` starts with `pluginver_`, and `plugin_id` names the parent plugin. The remaining fields are `display_name`, `description`, `manifest_version`, `release_notes`, `created_by`, `content_scan`, `components`, `reach` and `created_at`. For an upload made with an API key, `created_by` looks like `{ "type": "api_actor", "api_key_id": "apikey_01Nq9vN6rT2zH7uW4bX5mR8s" }`.